Adding values struck on different dates does not produce a value at one date. When a household brief has to sum a fund's net asset value (NAV) with a liquid balance, or total several funds' NAVs, it lists which values and as-of dates were combined, marks the total approximate, and, where dates differ, calls it an estimate valued as of different dates. Better still is a percentage the connected platform reports itself, cited to that platform, as the defensible figure. Both rules come from alts-brief, a skill in Anthropic's Claude for Financial Advisors plugin.